`/alts-brief`, a skill in Anthropic's Claude for Financial Advisors plugin, defines how Claude handles a missing performance metric. One that the alts platform answered without is marked "not available", and one that an error kept from the read is marked pending. It is never guessed, never shown as a dash implying zero, and never replaced by a different metric. The skill notes that MOIC and TWR are commonly asked for and commonly absent, and says to state that rather than offer TVPI in their place.